# Briefing: What to Expect from `/explore-data`

**Subject.** `/explore-data` is a skill in the Data Analyst plugin that Anthropic publishes in its knowledge-work-plugins GitHub repository. It builds a data profile, a summary of a dataset's shape, quality and patterns, and is invoked as follows:

```
/explore-data <table_name or file>
```

**When to use it.** The skill's own tips recommend it for a dataset that someone is exploring for the first time. In its words, the command gives "the lay of the land before writing specific queries."

**What it uses with a warehouse.** If a data warehouse is connected, the skill has ready SQL patterns for finding out how the schema is organized. PostgreSQL versions exist for listing tables, for retrieving column details and for measuring table sizes. Row counts are handled by a general pattern that is run table by table.

**A caution about large tables.** Profiling queries do not always read every row. For very large tables, which the skill puts at 100M+ rows, sampling is the default. Anyone who requires exact counts for such a table should mention that requirement.

**A caution about flags.** The profile includes data quality flags, and the skill describes them as heuristic, meaning that they come from rules of thumb. It states that "not every flag is a real problem, but each is worth a quick look." A flagged column therefore calls for a brief check, and the flag alone does not establish that the data is faulty.